**Is there a lesson on building a managed agent?**

*So I keep hearing the phrase "managed agents" and honestly I have no idea what they are, let alone how I'd make one. Is there anything on Claude Academy that starts from zero?*

Look at the course Claude Platform 101, which gives the topic a part of its own titled "Managed Agents". Two lessons make up that part, and their titles line up with your two questions. "What are managed agents?" is listed first, and "Building your first managed agent" comes second. Within the course, "Managed Agents" is placed after "Extending your agent" and before the final lesson, "Building with Claude Code".